Someone pointed a product catalog cleanup agent at the wrong data set, and many agents are now busy with useless work. The operator of the self-hosted Claude Managed Agents server wants it stopped.

The work is a workflow run from dynamic workflows (beta), the background execution of an agent-written script. The `cma-server sched` command lists open runs when it ends in `runs`. Replacing `runs` with `end-run <session-id> <run-id>` ends one run, and `end-run <session-id> --all` ends all of a session's runs. On Kubernetes:

```bash
kubectl -n cma-server exec deployment/cma-server -- /usr/local/bin/cma-server sched -config /etc/cma-server/config.yaml end-run <session-id> <run-id>
```

Use the earlier object names if the server values file sets `earlierNames: true`. The same replacement works in the Docker Compose form of the command. An ended run can't be resumed, so the operator should confirm the IDs first.